"What is Model Context Protocol? Connect AI to your world" is an Anthropic article dated October 31, 2025. It argued that AI models are only as good as the context provided to them. According to the article, people typically supply that context by copying and pasting from one tab to another, for example while working in Google Drive, Slack or an integrated development environment (IDE). It called this process slow and manual, said that it risks leaving out important context, and presented the Model Context Protocol (MCP) as the solution.